**We use `git replace` in our repo. Worktrees made by Claude Code show the old content instead of our replacements, and changing `GIT_NO_REPLACE_OBJECTS` in my shell did nothing. Why?**

Claude Code runs the git commands that check out a worktree's files with `GIT_NO_REPLACE_OBJECTS=1`, and it disregards whatever value you exported for that variable. So the files hold the original objects' content, not the replacements named by your `refs/replace/` entries. For the replaced content, make the worktree yourself and launch Claude Code in it:

```bash
git worktree add ../project-feature-a -b feature-a
cd ../project-feature-a
claude
```